A developer planning a code-migration product intends to use Managed Agents and wants every call from the application to that API timed and logged. The company has accounts on several clouds, so she needs to know where this interception is supported before picking a platform.

The feature is SDK middleware, code that the Anthropic SDK runs around each HTTP request and response. For Managed Agents, middleware support is in beta, for all models, on three platforms: the Claude API, Claude Platform on AWS, and Claude Models on Google Cloud (Anthropic managed).

Four other platforms list middleware support for the Messages API alone: Amazon Bedrock, Amazon Bedrock (bedrock-runtime), Claude Models on Google Cloud (Google managed), and Microsoft Foundry. She should choose from the first group. There, her middleware runs on her SDK client's calls to the Managed Agents API and does not see the model calls inside the agent's loop.